**Chat, session or Project: where a tag value comes from**

Whether a cost row carries a chat's tag value or a claude.ai Project's depends on where the usage happened. Outside a Project, with no `claude_project_id`, the chat or session supplies the value. Inside one, the Project supplies it, and a Project lacking that key yields null. There is no guarantee either way about values placed on a chat or session during its time in the Project. This is the behavior of a `tags.claude_apps[<key>]` entry in `group_by[]` on the Claude API's beta Get Cost By Dimension endpoint, `GET /v1/organizations/analytics/cost`.